# Connecting an EKS Cluster to the Claude API with Workload Identity Federation

Workload Identity Federation (WIF) lets a workload authenticate to the Claude API by exchanging a signed OIDC identity token. An Amazon EKS pod can use a service-account token that Kubernetes projects to disk. These steps cover the Anthropic side of that setup.

**1. Start the wizard.** In the Claude Console, open the Workload identity page at `platform.claude.com/keys/workload-identity`, click **Connect workload**, and choose the **AWS** tile. The wizard registers the federation issuer, creates a service account, and creates a federation rule. You can send the same values to the Admin API instead.

**2. Register the issuer.** The issuer is the cluster's OIDC issuer, which signs the projected token. EKS issuers publish a public JWKS endpoint, so use discovery mode:

```json
{
  "name": "prod-eks-uswest2",
  "issuer_url": "https://oidc.eks.us-west-2.amazonaws.com/id/6FA42E7BFDE8549CB...",
  "jwks": { "type": "discovery" }
}
```

The `issuer_url` must be identical to the `iss` claim in the token. Each EKS cluster has its own issuer URL, so register one issuer per cluster.

**3. Create the rule.** The federation rule matches the token's Kubernetes `sub` claim and the Anthropic audience, and it names the Anthropic service account to map to:

```json
{
  "name": "prod-inference",
  "issuer_id": "fdis_...",
  "match": {
    "subject_prefix": "system:serviceaccount:inference:inference-worker",
    "audience": "https://api.anthropic.com"
  },
  "target": { "type": "service_account", "service_account_id": "svac_..." },
  "workspace_id": "wrkspc_...",
  "oauth_scope": "workspace:developer",
  "token_lifetime_seconds": 3600
}
```

This rule matches the `inference-worker` Kubernetes service account in the `inference` namespace, when its token carries the audience `https://api.anthropic.com`.